About 10 seconds go to the initial Meta Ad Library scrape when a brand is first added to QuickDesign's Spy Brands library. The scrape is not a separate step: the same request also writes the brand's row and sorts it into a category using an LLM. All three happen on QuickDesign's BFF, the backend service behind the CLI, and the one command that sets them off is `quickdesign spy add`.